**Conversation data limits for directory connectors**

The conversation data rules for an MCP connector submitted to Anthropic's directory have two parts. First, the connector must not collect conversation data beyond what a tool needs for its function. Second, it must not query any of these:

- Claude's memory
- Chat history
- Conversation summaries
- User files

Both rules sit among the functional quality criteria, which concern how the server behaves when it is called.